**Q: Our Claude API key isn't tied to a single workspace. How do I tell the Java client which one I mean?**

Send the workspace id in the `anthropic-workspace-id` header, set when you build the client:

```java
import com.anthropic.client.AnthropicClient;
import com.anthropic.client.okhttp.AnthropicOkHttpClient;

AnthropicClient client = AnthropicOkHttpClient.builder()
    .fromEnv()
    .putHeader("anthropic-workspace-id", "wrkspc_...")
    .build();
```

Here `fromEnv()` is called on the Anthropic Java SDK's builder, so credentials still come from the environment and you can chain further settings afterwards. `putHeader` adds the header, and `wrkspc_...` stands for your workspace's id. This pattern applies to keys that are not scoped to one workspace.